The `diagnostics` key sits at the top level of a Claude API response, beside `id`, `content` and `usage` rather than inside any of them. When cache diagnostics explains a miss, it holds a `cache_miss_reason` object. In this example the system prompt changed, and `usage` shows 0 tokens read from the cache and 41850 tokens of cache creation.

```json
{
  "id": "msg_01Xyz...",
  "type": "message",
  "role": "assistant",
  "content": [{ "type": "text", "text": "..." }],
  "usage": {
    "input_tokens": 42,
    "cache_read_input_tokens": 0,
    "cache_creation_input_tokens": 41850,
    "output_tokens": 210
  },
  "diagnostics": {
    "cache_miss_reason": {
      "type": "system_changed",
      "cache_missed_input_tokens": 41850
    }
  }
}
```